**Q: I'm new to study coordination. I assumed unanticipated problems are always medical events, like a bad drug reaction. Is that how the clinical-trial-protocol skill treats them?**

No. The clinical-trial-protocol skill in Anthropic's anthropics/healthcare repository lists seven examples of unanticipated problems, and several are not medical events. The clinical ones are a cluster of similar adverse events suggesting increased risk and a single occurrence of serious injury that was not anticipated. The others concern how the study is run: a protocol deviation that increases risk to participants, a breach of confidentiality, loss of study drug or device, a participant complaint about research conduct that raises safety concerns, and an error in the informed consent process that affects participant rights or welfare.